University library staff catalog thousands of digitized theses by submitting them to Claude in one bulk job. Hoping that the reading-room search assistant will respond quickly the next morning, a developer slips an entry with an output limit of zero into that job. The entry is refused.

That entry is an attempt at cache pre-warming, where `max_tokens: 0` loads a prompt prefix into Claude's prompt cache without generating output. The Claude API rejects `max_tokens: 0` inside a Message Batches request. Pre-warming targets time-to-first-token, the wait before a reply begins, and that does not apply to batch processing. A cache entry written during a batch would also likely expire before the follow-up request runs.

The search assistant should send its pre-warm as an ordinary Messages API call, at application startup or on a scheduled interval.